**The src/hooks/ directory of @zoom/videosdk-react**

`src/hooks/` holds the custom React hooks of `@zoom/videosdk-react`, the official React SDK for integrating the Zoom Video SDK into React apps. The Zoom plugin's React hooks reference, in the anthropics/knowledge-work-plugins repository, shows seven entries in this directory: `useSession`, `useSessionUsers`, `useMyself`, `useVideoState`, `useAudioState`, `useScreenshare` and `useScreenShareUsers`.

```
├── hooks/               # Custom React hooks
│   ├── useSession
│   ├── useSessionUsers
│   ├── useMyself
│   ├── useVideoState
│   ├── useAudioState
│   ├── useScreenshare
│   └── useScreenShareUsers
```